# Glossary: four names to know before calling Claude on `bedrock-runtime`

These entries apply to Amazon Bedrock's `bedrock-runtime` endpoint, which offers the `InvokeModel` and `Converse` APIs.

**`anthropic_beta`.** This is an array in the JSON request body that lists the beta features a request turns on. The Anthropic SDK and the `ant` command-line tool both call InvokeModel on this endpoint, and InvokeModel takes beta names from this array. It does not read them from a header.

**`bedrock-2023-05-31`.** This is an API version string, and its location depends on the client. A Boto3 caller writes it into the body under the key `anthropic_version`. A caller using the Anthropic Rust SDK adds it to the client builder as `.default_header("anthropic-version", "bedrock-2023-05-31")`, a line that models numbered 4.6 or lower require. Those models don't support the newer API version `2026-10-21` on Bedrock, and a request that sends it can return a 400 error. The body key is spelled with an underscore and the header name with a hyphen.

**Bearer token.** This is a credential that authenticates to Bedrock in place of AWS credentials. It helps in corporate settings where a team needs Bedrock access but doesn't manage AWS credentials, IAM roles or account-level permissions.

**`AWS_BEARER_TOKEN_BEDROCK`.** This environment variable carries the bearer token. An Anthropic SDK picks it up when it resolves credentials from the environment, and `ant` reads the same variable. The variable is not the only route for SDK users, because the token can also be handed to an SDK client in code.